A custom tool is the replacement for a Claude API call whose result an agent needs while its session is running. In Claude Managed Agents (beta), when such a call has to leave a `limited` sandbox, make it from a custom tool that your application runs. Keep the tool narrow, and have the application check the input it receives.